**New to this. I turned on Worktree in the Claude Desktop Code tab and my app can't find `.env`. The file is in my project folder but it's gitignored. How do I get it into the session's copy?**

Create a file named `.worktreeinclude` in your project root. That file is how you include gitignored files, such as `.env`, in new worktrees. A worktree is the isolated Git copy of the project that a session runs in when **Worktree** is on.

Take care at the other end as well. Files that Git ignores don't count as changes, so Desktop can delete the worktree when the session is archived. Copy any ignored files you need to a folder outside the worktree before that happens.